# Decision guide: can this deployment use Claude structured outputs?

Structured outputs constrain Claude's response to a JSON schema sent with the request. Three questions settle whether they fit a project.

**Does code need to read fields out of free text?** If the job is to turn something unstructured, an invoice for example, into values such as a customer name, a date, line items and a total, the feature matches the need.

**Is the platform covered?** Structured outputs are stable on Microsoft Foundry, on Claude Models on Google Cloud in both its Anthropic managed and Google managed forms, on Claude Platform on AWS, on Amazon Bedrock and Amazon Bedrock (bedrock-runtime), and on the Claude API.

**Is the model supported?** Find the model ID in this table.

| Family | Model IDs that support structured outputs |
|---|---|
| Fable | `claude-fable-5-2`, `claude-fable-5-1`, `claude-fable-5` |
| Mythos | `claude-mythos-5-2`, `claude-mythos-5-1`, `claude-mythos-5`, `claude-mythos-preview` |
| Opus | `claude-opus-5-6`, `claude-opus-5-5`, `claude-opus-5`, `claude-opus-4-8`, `claude-opus-4-7`, `claude-opus-4-6`, `claude-opus-4-5-20251101` |
| Sonnet | `claude-sonnet-5-6`, `claude-sonnet-5-5`, `claude-sonnet-5`, `claude-sonnet-4-6` |
| Haiku | `claude-haiku-5-5`, `claude-haiku-4-5-20251001` |

Two entries carry a date suffix that belongs to the ID as listed: `claude-opus-4-5-20251101` and `claude-haiku-4-5-20251001`. A team running an invoice pipeline on the Claude API with `claude-sonnet-5-5`, for instance, answers yes to all three questions: the task is extraction, the platform is stable, and the model appears in the Sonnet row. A team on the Claude API using `claude-opus-4-7` finds its ID in the Opus row and reaches the same result.